Can a freelance presentation designer reuse the slot numbers from one client's template when building slides for another client? The ppt-template-creator skill in Anthropic's anthropics/financial-services repository treats those numbers as tied to each file. It requires every generated skill to document placeholders by `idx`, the index read from `placeholder_format.idx` in python-pptx, because placeholder idx values are template-specific. The numbers come from analyzing each template's layouts, and the generated SKILL.md records them in a Placeholder Mapping table per layout, along with type, position and use. The bracketed values are filled in from that analysis:

```
| idx | Type | Position | Use |
|---|---|---|---|
| [idx] | TITLE (1) | y=[Y]" | Slide title |
| [idx] | BODY (2) | y=[Y]" | Subtitle/description |
```